A data analyst has Claude call a reporting service from a Slack channel with a bearer token, and she asks her administrator where that token ends up.

The team runs Claude Tag in a self-hosted environment behind a self-hosted Agent Proxy, a public beta proxy in their own network that describes each HTTP or HTTPS request to Anthropic in a check before forwarding it. The proxy removes the session's `Authorization` header and `Proxy-Authorization` before that check. Anthropic receives the name `Authorization`, not its value, and when the proxy forwards the header, it sends it only to the request's own host, here the reporting service.

The administrator adds one caveat. A credential for the session still reaches Anthropic in its own field of the check. GitHub traffic under Anthropic-managed git also differs: there the proxy relays the request to Anthropic with `Authorization` removed, so that token isn't used.